A release is two weeks away, and Rahel, the release manager, is nervous about adding approval rules that might stall merges. She wants to watch what the rules would say on real pull requests before anyone is bound by them.

Claude Approvals offers that trial through observe mode. Claude Approvals is a check on GitHub pull requests that reports who still has to approve, and both of its starter policies, "Let Claude approve when Code Review passes" and "Keep two people on each change", begin with this setting in `.claude/approvals.yml`:

```yaml
mode: observe
```

In observe mode, the **Claude Approvals** check shows what the policy would decide and normally counts as passing. Rahel can copy either starter policy and compare the check titles with her reviewers' decisions. She must leave that line in place for now, because a policy file with no `mode` line is enforced.